**We expose several models in our Claude Desktop deployment. Which one does the skill scan use, and does the choice matter?**

It matters, because how well a scan detects a malicious skill or plugin depends on the model that runs it. For skill scanning, Claude Desktop on third-party (3P) picks from your organization's model list in this order of preference: Opus, then Sonnet, then Haiku, then another model. A list with both an Opus and a Haiku model would normally have scans run on the Opus one. Large content is the exception: a skill with a text file over 100 KB, or a skill or plugin with over 400 KB of text in total, goes to one of the models that allow larger skills.